Most questions to a chess coaching app are casual, but a tricky endgame deserves deeper work. The developer flips a request-wide setting for those turns and sees cache writes spike.

That setting is top-level effort, a lever that trades cost for intelligence, and changing it mid-conversation discards most of the prompt cache. A per-message effort change avoids this. In Anthropic's October 20, 2026 test on the Messages API with the 5-minute cache, a top-level change (to `low` on Claude Fable 5.1 and Claude Sonnet 5.5, to `high` on Claude Opus 5.5 and Claude Haiku 5.5) read only the 20,000-token system prompt and rewrote the other 81,000 tokens. The per-message change read all 101,000 tokens and wrote none, matching an unchanged request.

The coach should change effort per message. The first such change may send a beta header.